**Q: I've been skeptical of coding agents for a while. What did DoorDash's Andy Fang say changed, and what would he tell a doubter like me?**

In Anthropic's Office Hours interview with Claude Code creator Boris Cherny, DoorDash co-founder and CTO Andy Fang said there had really been an inflection point with the latest models in their ability "to just figure things out." He did not name specific model versions. The remark followed his story of a Claude Code attempt that had failed earlier and then worked, probably at the beginning of 2026. For doubters, his view was that the change is "very hard to believe" until you actually force yourself to play with it.